A client service associate prints a review document for the meeting and finds no risk or stress-test figures in it, and no note explaining their absence. The advisor had declined to save the household's holdings. The associate wonders whether a note should be there.

The silence is intended. When the analytics are left out for lack of agreement to a save, the `/pre-meeting` skill of Anthropic's Claude for Financial Advisors plugin keeps the document quiet about it, including the Data Note, the Executive Summary and Portfolio Review. Its reasoning is that a line about them would tell whoever reads the document that something is still owed when nothing is. The one explanation is a single line in the close, in chat, which tells the advisor that the analytics run only on a saved portfolio and what saying yes would do.